Printing an answer from Claude Opus 5.6 that was produced with moderate token savings takes three steps in Python: create a client, send the Messages API request, and print `block.text` from each text block of the response. The token-spending level comes from the `effort` key in the `output_config` dictionary, here set to `"medium"`.

```python
client = anthropic.Anthropic()

response = client.messages.create(
    model="claude-opus-5-6",
    max_tokens=4096,
    messages=[
        {"role": "user", "content": "Explain when to cache database queries"}
    ],
    output_config={"effort": "medium"},
)

for block in response.content:
    if block.type == "text":
        print(block.text)
```